**The `attachment` field of an external key config**

`attachment` is a field of the `BetaExternalKey` object in the Claude API (beta). It reports whether any workspace uses the external key config to encrypt its data, through a `type` of either `"attached"` or `"unattached"`. Live workspaces count, and so do archived ones, because an archived workspace's data remains encrypted under the config. Deleted workspaces are not counted.

```json
"attachment": {
  "type": "attached"
}
```